After moving their login service to a new domain, a university's systems team deleted the old entry and tried to add the new address, only to see "This organization has reached its limit of 5 registered gateways, which includes token endpoints".

In Claude Tag, connecting an authorization server registers its audience address (the **Issuer URL**, or the token endpoint if that field was empty) as a gateway. Removing the server from the **Authorization servers** table leaves that address registered, still occupying a place in the limit. To free it, the team also clicks **Remove** in that address's row of the **Gateways** table on the **Federated agent access** page.

Changing a server's address follows the same route: do both removals, then connect the server again with the new address. Connecting needs an organization Owner or an admin with full Claude Tag management permission.